**I only see a login screen. Where do I enter my provider settings in Claude Desktop?**

*I assume I need to make an Anthropic account first?*

Don't. For single-machine setup of Claude Desktop on third-party (3P), launch the app and do not sign in or create an Anthropic account. The settings go in the in-app configuration window, which you open in two steps:

1. Choose **Help → Troubleshooting → Enable Developer Mode**.
2. Choose **Developer → Configure Third-Party Inference…**.

On macOS, both menus are in the menu bar. On Windows and on Linux (beta), click the application menu ☰ in the top-left of the login screen to find them.